**Q: We develop on laptops and deploy to Cloud Run. Is there one way to authenticate `AnthropicGoogleCloud` that fits both?**

Use Application Default Credentials (ADC), the recommended method for `AnthropicGoogleCloud`, the Anthropic Python SDK client for Claude Models on Google Cloud (Anthropic managed). When you pass neither `token_provider` nor `credentials`, the client discovers credentials through `google.auth.default()`. ADC covers:

- `gcloud auth application-default login`
- `GOOGLE_APPLICATION_CREDENTIALS`
- workload identity on GKE and Cloud Run
- the GCE and Cloud Functions metadata server

Your laptops can use the gcloud login while the deployed service uses workload identity. Keep the timing in mind: ADC is loaded lazily on the first request, not when you construct the client, and it is then cached for the life of that client.